Server-managed settings are an organization-level control for Claude Code, available with a Claude subscription on the Team and Enterprise plans. They are not offered on Amazon Bedrock, Claude Platform on AWS, Google Cloud (Anthropic managed), Google Cloud (Google managed), or Microsoft Foundry. Server-managed settings configured in a claude.ai Team or Enterprise organization also do not reach a session that authenticates with an Anthropic Console API key.